A developer writing her first Claude Code plugin wants it to read a small configuration file from the project folder, and she would like to see how working plugins handle this before she designs her own.

The plugin-dev toolkit in the GitHub repository anthropics/claude-plugins-official covers this in its plugin-settings skill. That skill includes a reference file, `real-world-examples.md`, which analyzes two production plugins, multi-agent-swarm and ralph-loop. Both use the `.claude/plugin-name.local.md` pattern: a markdown file with YAML frontmatter between `---` lines for configuration, followed by a markdown body for free text. In multi-agent-swarm the body is a task assignment, and in ralph-loop it is a prompt. The ralph-loop sample begins like this:

```markdown
---
iteration: 1
max_iterations: 10
completion_promise: "All tests passing and build successful"
started_at: "2025-01-15T14:30:00Z"
---

Fix all the linting errors in the project.
```